**Q: A coworker told me Claude Projects are only for Team and Enterprise customers. True?**

That's mistaken. Anthropic's "Skills explained" guide, dated March 5, 2026, says Projects are available on all paid Claude plans; the part it ties to Team and Enterprise plans is team collaboration. Projects are self-contained workspaces, each with its own chat history and knowledge base. Every project includes a 200K context window where a user can upload documents, provide context and set custom instructions, and those instructions apply to all conversations within that project. One caveat for developers: the guide notes that in Claude Code, projects now work differently.